New projects built on the Zoom Meeting SDK for Windows are to be native Visual Studio projects, with a `.sln` file plus a `.vcxproj` file, and never CMake projects. The rule is presented as a preference hard-won from real project experience, to be followed whenever a new project is created. Claude receives it from the Zoom plugin's `zoom-meeting-sdk-windows` skill, under the heading "Do NOT use CMake — Use native Visual Studio `.vcxproj`".